**Does Anthropic expose Claude Academy training records over an API, and would people who've left our company still be in them?**

Yes to the first, no to the second. The Admin API lists Claude Academy enrollments with this call:

```
GET /v1/organizations/academy/enrollments
```

An enrollment records one member's standing in one course. The list has two limits: it covers only current members, and only those of their enrollments that count toward your organization. Someone who is no longer a member isn't listed, and neither is a current member's enrollment that counts toward a personal account. A member has at most one enrollment in each course, so the same member and course won't appear as two enrollments. The call needs an Enterprise Admin API key with the `read:academy` scope from a Claude Enterprise organization.